A page can turn dark in two ways: the viewer prefers a dark color scheme and the page is not set to `data-theme="light"`, or the page's root carries `data-theme="dark"`. Covering both cases takes two selectors holding the same token values, such as `--accent: #4FBFA5`:

```css
@media (prefers-color-scheme: dark) {
  :root:not([data-theme="light"]) { --accent: #4FBFA5; }
}
:root[data-theme="dark"] { --accent: #4FBFA5; }
```

Anthropic's small-business plugin uses this arrangement for the dark palette in `artifact-style.md`.